Requests about time off and working schedules each have a named tool when Claude is connected to the Darwinbox HR platform. Leave and holidays are covered by `darwinbox_apply_short_leave`, `darwinbox_apply_leave_encashment` and `darwinbox_apply_optional_holiday`. Working away is covered by `darwinbox_apply_work_from_home` and `darwinbox_apply_outduty`. Shifts and weekly offs use `darwinbox_apply_shift_change`, `darwinbox_apply_shift_change_regularize`, `darwinbox_apply_shift_swap`, `darwinbox_apply_weeklyoff_change` and `darwinbox_apply_assign_shift_weeklyoff`. All ten appear in the Claude marketplace tool list for Darwinbox's MCP server.